The EasyPost plugin in the Claude marketplace connects an EasyPost account to Claude and lists tools for shipments and for pickups. Its shipment tools include `create_shipment`, `get_shipment` and `buy_shipment`. Its pickup tools include `create_pickup`, `buy_pickup` and `cancel_pickup`. Both groups have a create tool and a buy tool, while the get tool belongs to shipments and the cancel tool to pickups.